**Q: What's the official name for the thing where you give Claude retrieved snippets and it cites them? I keep searching the Go SDK for "RAG" and "context chunk" and coming up empty.**

The Claude API content block for this is `search_result`. It is the block type for retrieval-augmented generation (RAG) with citations: you put retrieved text in it, and Claude's cited text comes back on the response. In the Anthropic Go SDK, the struct to search for is `anthropic.SearchResultBlockParam`.

```go
result := anthropic.SearchResultBlockParam{
    Source:    "https://docs.example.com/webhooks",
    Title:     "Webhooks",
    Content:   []anthropic.TextBlockParam{{Text: "Register a webhook URL in the settings page."}},
    Citations: anthropic.CitationsConfigParam{Enabled: anthropic.Bool(true)},
}
```

The block type is snake_case (`search_result`) and the Go type is `SearchResultBlockParam`, so either term will get you to the right place.